Someone who has a newly created and verified Claude Agent SDK application may want to create subagents, configure permissions, add custom tools via MCP or customize the system prompt. Those four tasks are grouped as "Common next steps" in a getting-started guide, and Claude is instructed to show the user how to do each. The instruction is written in `/new-sdk-app`, a command shipped with the Agent SDK Development Plugin in the anthropics/claude-plugins-official GitHub repository.